For months, Mei has maintained a home-made loop: send a prompt to Claude, see which tool it asks for, run the tool, pass the result back, and go around again. The code works, but she also has to keep a server running for it, and she would prefer to spend her time on the product.

What Mei wrote is the standard agent loop: Claude reasons, calls a tool, reads the result, and repeats until the job is done. Claude Managed Agents takes that same loop and hosts it on Anthropic's infrastructure, so she no longer has to write or run it. She defines an agent with its tools, persona and capabilities, configures a sandbox environment, and starts a session from her application. The reason-call-read cycle then runs on Anthropic's side, inside an isolated container.